**Deciding which GitHub accounts can link to a Claude organization**

An administrator may want only approved GitHub accounts linked to a Claude organization. On Team and Enterprise plans, that decision belongs to Owners, who can select the permitted GitHub organizations as well as the permitted personal accounts. Accounts outside the allowed selection do not get linked. This capability is part of Claude Code on the web, and Anthropic published it as a changelog entry dated December 1, 2026.